**Worked example: how much did this Managed Agents session cost, and how long did it work?**

A session in Claude Managed Agents is one running agent instance inside an environment. Suppose a session has just gone `idle` and you want to know its cost and duration. Fetching a session is an inspection call, the kind typically made from a terminal rather than from application code. With the `ant` CLI:

```sh
ant beta:sessions retrieve --session-id "$SID"
```

The returned object has three fields that bear on the question: `usage`, `stats` and `budget`.

*Step 1: cost.* Read `usage.list_cost`. It has the shape `{amount, currency}` and prices the session's consumption at public list rates. The amount is an integer string in minor units (cents), so `"1250"` means 1,250 cents, or $12.50. Everything in `usage` is cumulative, including the token counts and `server_tool_use`, which counts web search and web fetch requests.

*Step 2: compare with the cap.* `budget` holds the session's spend cap when one was set at creation. Its amount is also in cents: `"500"` is $5.

*Step 3: time.* The name `active_seconds` appears twice, with two meanings. Imagine that two threads each ran for 60 seconds over exactly the same minute.

| Field | Rule | Result here |
|---|---|---|
| `usage.active_seconds` | Time with at least one thread running; concurrent overlap counted once | 60 |
| `stats.active_seconds` | Per-thread time added together | 120 |

To report how long the session had any work in progress, quote the `usage` value. To report the total of all threads' working time, quote the value from `stats`, the timing-statistics object.